Sam wired up a "branch this chat" button in a brainstorming tool. Clicking it produces a new ID, yet no reply from the agent ever appears, and he suspects a bug.

Nothing is broken. In the Claude Agent SDK for Python (v0.1.51 or later), `fork_session()` writes the new transcript file and returns its ID as `fork.session_id`, but it doesn't run the agent. The fork waits on disk until `query()` resumes it, with the ID passed as `resume` in `ClaudeAgentOptions`.

```python
from claude_agent_sdk import ClaudeAgentOptions, ResultMessage, fork_session, query

DEMO_DIR = "/path/to/project"

async def branch(source_id: str) -> None:
    fork = fork_session(
        source_id,
        directory=DEMO_DIR,
        title="Worktree CLI names (round 2)",
    )
    opts = ClaudeAgentOptions(
        model="claude-haiku-5-5",
        cwd=DEMO_DIR,
        resume=fork.session_id,
    )
    async for msg in query(prompt="Give me three more names.", options=opts):
        if isinstance(msg, ResultMessage):
            print(msg.result)
```

The agent loads the forked history and continues from there.